# Worked example: which mapping wins in the Claude Tag gateway sample

The sample gateway in anthropics/claude-tag-wif-gateway-sample maps each verified Claude Tag token to a principal and the services it may use. Suppose its `config.yaml` has exact pins under `principals` and an `organization_principals` entry keyed by `wimse://identity.anthropic.com/org/<YOUR_ORG_ID>/agent/`. That entry grants every agent in the organization the same access without individual pins, and the gateway starts only if the key is complete and ends in `/agent/`.

Each token's subject names a single agent, as `wimse://identity.anthropic.com/org/<YOUR_ORG_ID>/agent/<AGENT_ID>`, with an `org_` organization ID and a `cagt_` agent ID. Precedence runs from exact pins, to the organization entry, to `channel_principals`, the mapping on `slack_channel_id`.

1. **A pinned agent of the organization calls.** Its subject fits both the pin and the prefix. The pin wins, so the agent keeps its own services.
2. **An unpinned agent of the organization calls from a Slack channel.** The organization entry applies, and it would apply ahead of a `channel_principals` entry if one were enabled.
3. **A workspace-wide request arrives.** The token has no `slack_channel_id` claim, since that claim is present only when Claude is acting in one Slack channel. No `channel_principals` entry could match it, so the outcome rests on the subject.
4. **The connection check's reserved control agent calls.** An organization entry never matches this agent, so it cannot inherit the organization's services. Its exact pin must stay in the config.
5. **An unpinned agent of another organization calls.** With `channel_principals` left commented out, nothing matches: the subject fails the prefix and the gateway answers 403. The connection check's wrong-subject probe verifies this rejection.